**`ant auth logout --all` or `ant auth logout --profile admin` after using the Claude Admin API: what's the difference?**

Both revoke tokens on the server, but their reach differs.

`ant auth logout --profile admin` handles one profile: it revokes that profile's tokens and deletes its credential. It fits the case where you switched back to another profile, because switching leaves the admin credential on disk. Run it if you won't need that credential for your next admin session.

`ant auth logout --all` revokes the tokens and removes every profile and credential. Choose it when the profile you signed in under is your only one, since there is nothing to switch back to and that profile would otherwise stay active.